**Claude Opus 5.6 requests under zero data retention**

Claude Opus 5.6 (`claude-opus-5-6`) returns an error on the Claude API for one group of customers: those who have zero data retention, abbreviated ZDR, and who aren't eligible to use ZDR with this model. According to Anthropic's Dec 21, 2026 changelog entry, such a customer's requests to Claude Opus 5.6 keep returning the error until the customer turns data retention on. Both conditions must apply, meaning that the customer has ZDR and also lacks eligibility to use it with Opus 5.6.